The policy-monitor skill of the privacy-legal plugin in anthropics/claude-for-legal describes Apple App Privacy (the "nutrition label") and Google Data Safety as self-declared and FTC-enforceable. In its account, a company that updates its privacy policy without updating its App Store label has a material, regulator-visible inconsistency. The skill calls for two checks: when the label was last updated, and whether it matches the current policy's data categories, purposes and sharing.